# Troubleshooting: Claude has gone quiet on a pull request after /ship or /steward

**Symptom.** You ran `/ship` or `/steward` in Claude Code, and Claude no longer responds to checks or comments. That ongoing work is called a watch.

**First check.** In a terminal session, type `/tasks` after the review has finished, while Claude is idle. A scheduled task whose name starts with `/steward --tend` means the watch is still running. To confirm that one has ended, look for a line beginning `Stopped watching`.

**The watch is running but waiting.** A permission rule that asks on `Bash(git push *)` or `Bash(git *)` applies during a watch, even in auto mode, and the watch holds until you answer its prompt. You may not have seen that prompt earlier, because `/ship` can make its own commit and push without it.

**No watch started.** With a deny rule such as `Bash(git push *)`, `/ship` leaves the commit and push to you, and no watch begins.

**The watch ended.** Compare what happened with these causes:

- **Pull request:** it was merged or closed, seven days passed, or PR Steward (the agent that an organization sets up) labeled it.
- **Checkout:** you checked out another branch or changed git's settings.
- **Session:** it ended, you started another watch or a `/loop` with a task, you ran `/clear`, `/resume` or `/branch`, or it was in plan mode when Claude next checked the pull request.
- **Failure:** an error, a declined prompt or a usage limit can cut a watch short.

**The opposite problem.** Closing the pull request doesn't always end things. A watch that can't see checks or comments can continue after you close it.